A session's `budget` in Claude Managed Agents is its spend cap, and it is also the only control that resumes a session that has hit the cap. At that point the session pauses and emits `session.status_idle` with `stop_reason.type` `budget_reached`. The state is not terminal, yet no event that the client sends can wake it. Changing the `budget`, typically by raising it, or removing it lets the work resume. A client that does neither treats the session as done.